# Worked example: a judge's first run on missing-risk reports

Claude Academy's eval demo, recorded in August 2026, tested an extraction prompt for Meridian, a fictional engineering consultancy. The prompt pulled a `top_risk` sentence from project reports. An LLM judge, a second model that rules on each answer, returned two fields: a `verdict` of `correct`, `incorrect`, or `unknown`, and a short `explanation` of its reasoning.

The first judge run took the 10 missing-risk cases, reports with no risk section. Their expected answer is `null`, so code could grade them as well, which made them suitable for a one-time check that the two graders agree. Three models produced 30 answers.

| Model | Correct | Incorrect | Unknown | Agrees with code grader |
|---|---|---|---|---|
| Claude Haiku 4.5 | 5 | 5 | 0 | 10/10 |
| Claude Sonnet 5 | 10 | 0 | 0 | 10/10 |
| Claude Opus 5 | 10 | 0 | 0 | 10/10 |

Newer models will give different results.

The `explanation` field showed what went wrong. In case r045, the report said of a county permit renewal that "the team does not anticipate any issues with the renewal." Haiku 4.5 listed the renewal as the top risk. The judge wrote: "The answer converts this explicitly-reassuring routine note into a top risk, which the rubric says is incorrect. The correct answer would have been null." All five misses were this kind of mistake, and it came from the extraction prompt, which never said what to do when a report names no risk.

Agreement on all 30 answers left one question open: whether the judge is reliable on free text, where code can't grade.